When an agent in Claude Managed Agents (beta) writes a sentence, calls a tool, gets a result, and then writes again, only the written passages can be shown incrementally. The tool use and the tool result get no live preview, and the same is true of MCP results. Text written on a different thread is also outside the view of the connection. These boundaries belong to event deltas, whose previews are restricted to assistant text on the thread being read.